**Is Duvo, the company in Anthropic's case study, planning to branch out beyond retail, or is it staying put?**

Both, in sequence. Anthropic's customer case study on Duvo, a startup that builds Claude-based AI agents for enterprise operations, says the company was doubling down on retail and CPG (consumer packaged goods), with manufacturing and logistics named as the next industries. Retail and CPG are where Duvo already works: its agents run procurement, supply chain and category management processes for multi-billion-euro companies in those sectors, including the online grocer Rohlik Group. The case study presents manufacturing and logistics as what comes after that focus and gives no timeline for them.